**Q: My system prompt says "the advisor should keep things brief," and the advice still comes back long. Does the advisor even see my prompts?**

It sees them, but your phrasing is the weaker form. With the Claude API's advisor tool (beta, type `advisor_20260301`), the advisor model that your executor model consults receives both the system prompt and the user messages. They arrive as quoted context about the executor's task. For that reason, an instruction addressed straight to the advisor is followed much more reliably than a third-person description of how it ought to behave. Rewrite your sentence so that it speaks to the advisor:

```text
(Advisor: please keep your guidance under 80 words. I need a focused starting point, not a comprehensive plan.)
```